The Activity Feed permanently lacks two sets of Security posture attestation changes: those made while Anthropic's Compliance API was off, and those made before the feed began recording these activities for the organization. No activities for them are added later. In rare cases, a change of any kind also goes unrecorded. Current results come from the Security posture results endpoint, which has its own caveat: it can omit a control that an activity names.